`managed-agents-2026-04-01` is the beta header for Claude Managed Agents. The feature has beta status on two platforms, the Claude API and Claude Platform on AWS. Among its environments are those of the `self_hosted` kind, which prebuilt workers serve; these workers come as `ant` CLI commands and as SDK workers for Python, TypeScript and Go.